# User Pipes in the Zoom Video SDK for Linux

The video-sdk skill of the partner-built Zoom plugin, kept in the GitHub repository anthropics/knowledge-work-plugins, describes the Zoom Video SDK for Linux as a hierarchy of objects reached from one singleton. Level 4 of that hierarchy holds the user pipes. A pipe is the object through which an application subscribes to the raw video or raw share data of one specific user.

Because a pipe belongs to a user, a user object has to be found first. `CreateZoomVideoSDKObj()` yields the `IZoomVideoSDK*`, and `sdk->getSessionInfo()` yields the `IZoomVideoSDKSession*`. The session offers `getMyself()`, which returns the current `IZoomVideoSDKUser*`, along with `getAllUsers()` and `getRemoteUsers()`, each of which returns an `IVideoSDKVector<IZoomVideoSDKUser*>*`. Every user exposes two pipes of the same type: `GetVideoPipe()` and `GetSharePipe()` both hand back an `IZoomVideoSDKRawDataPipe*`.

Data arrives through a delegate, a class whose callbacks the SDK invokes. For video, the application subclasses `IZoomVideoSDKRawDataPipeDelegate` and overrides two methods. `onRawDataFrameReceived` is where YUV420 frames are processed, and `onRawDataStatusChanged` reports the video turning on or off.

```cpp
IZoomVideoSDKRawDataPipe* videoPipe = user->GetVideoPipe();

class VideoDelegate : public IZoomVideoSDKRawDataPipeDelegate {
    void onRawDataFrameReceived(YUVRawDataI420* data) override {
        // Process YUV420 frame
    }

    void onRawDataStatusChanged(RawDataStatus status) override {
        // Video on/off
    }
};

videoPipe->subscribe(ZoomVideoSDKResolution_720P, new VideoDelegate());

// Unsubscribe
videoPipe->unSubscribe();
```

A screen share is handled the same way. The application takes the share pipe and passes `subscribe` a resolution and a delegate; the plugin's example asks for 1080P.

```cpp
IZoomVideoSDKRawDataPipe* sharePipe = user->GetSharePipe();
sharePipe->subscribe(ZoomVideoSDKResolution_1080P, new ShareDelegate());
```